**I want to tear down an agent with `terraform destroy` but leave its scheduled deployment running. The deployment is a separate resource, so it survives, right?**

It doesn't. In the Anthropic Terraform provider, destroying an `anthropic_beta_agent` (the beta resource for a Claude Managed Agents agent) archives the agent permanently and archives its deployments along with it. If a deployment has to live on, move it to a new agent before you destroy the old one.

Destroying an `anthropic_beta_deployment` directly is equally final: the deployment is archived permanently, and that ends its schedule. Some of the provider's resources also have deletion protection, on by default. While it's on, `terraform destroy` stops with an error instead.